**Join the names or repeat the field?**

Someone enabling several experimental Claude features at once has two layouts available. On the Claude API, this repeated form:

```http
anthropic-beta: feature1
anthropic-beta: feature2
anthropic-beta: feature3
```

has the same effect as the single line `anthropic-beta: feature1,feature2,feature3`. The exception is Claude Models on Google Cloud (Google managed), which honors one of the repeated headers and ignores the others. At the command line, the Claude Platform CLI takes either `--beta feature1 --beta feature2` or the joined `--beta feature1,feature2`, both through its `--beta` flag.